# Four assumptions to test before shipping a Python Agent SDK app

Each assumption below seems reasonable when writing against the Claude Agent SDK for Python, and each one fails under specific conditions.

**"Every link from an MCP tool is in `resourceLinks`."** The `resourceLinks` key of `UserMessage.tool_use_result` lists the `resource_link` blocks from an external MCP server's tool (Python Agent SDK 0.2.150 or later, Claude Code v2.1.257 or later). The list is capped. The Claude Code CLI retains no more than 50 links for a result and stops appending when the serialized JSON reaches 64 KiB. Results with no links and results from subagents lack the key altogether.

**"My own tools behave like external ones."** Tools defined in-process with `tool()` never produce `resourceLinks`. Their `resource_link` blocks are flattened to text by the SDK, so the CLI receives no link blocks from them.

**"The error Literal is exhaustive."** `AssistantMessage.error` is typed as `AssistantMessageError`, which covers `"authentication_failed"`, `"billing_error"`, `"rate_limit"`, `"invalid_request"`, `"server_error"` and `"unknown"`. Values outside the Literal, such as `max_output_tokens`, can still come from the CLI process, and the SDK does not rewrite them. Send them down the `unknown` branch. The TypeScript `SDKAssistantMessageError` type shows every value the CLI can emit.

**"Nothing arrives after the `ResultMessage`."** With `CLAUDE_CODE_EMIT_SESSION_STATE_EVENTS=1` set, the session emits `SystemMessage` values whose `subtype` is `session_state_changed`, with the state in `message.data["state"]`. One of these can follow the result. Since `receive_response()` ends at the `ResultMessage`, code that follows the session between turns should iterate with `receive_messages()`.